Public package registries, PyPI and npm among them, get no extra outbound access by default in a Claude API cloud environment created with `limited` networking; they would be reachable only through `allowed_hosts`, the container's domain list. One flag opens them up, and a beta `POST /v1/environments` request that lists `packages` under this policy is required to set it to `true`. The flag is `allow_package_managers`, whose value on creation defaults to `false`.

```json
"networking": {
  "type": "limited",
  "allow_package_managers": true,
  "allowed_hosts": ["api.example.com"]
}
```